On a Monday morning, a support engineer named Dawit gets a ticket from a language school: Friday's lessons never showed up as finished in the school's scheduling tool. The tool relies on Zoom notifying it when each meeting ends, and Dawit wants to look at Zoom's side before digging through his own server.

Those notifications are webhooks, real-time messages that Zoom sends to a subscribed endpoint for events such as `meeting.ended`. According to the webhooks subscriptions reference in the Zoom plugin, part of Anthropic's knowledge-work-plugins repository, webhook logs are checked in the Zoom Marketplace portal. The path is App → Webhooks → Logs. Dawit goes to https://marketplace.zoom.us/, opens the app, selects Webhooks and then Logs. The reference lists this check among its steps for testing webhooks.